# A four-session study plan for a developer new to the Claude API

This plan covers tool use, streaming, thinking and prompt caching. Each session pairs a reading with something to produce.

**Session 1: tools.** Read `https://platform.claude.com/docs/en/agents-and-tools/tool-use/overview.md` for the tool definition schema, the `tool_choice` options and tool-result handling. Define one tool and return its result. Async tools are a follow-up topic with seven pages in the same folder: `async-tools.md`, `make-tool-calls-async.md`, `async-tool-loop.md`, `handle-async-tool-output-safely.md`, `manage-async-tool-calls.md`, `async-tools-with-other-features.md` and `async-tool-errors.md`.

**Session 2: streaming.** A streamed response is made of defined event types. Learn them at `https://platform.claude.com/docs/en/build-with-claude/streaming.md`, run one of its SDK examples and compare your handler with its best practices.

**Session 3: thinking.** Keep two readings apart. Extended thinking, with its parameters and `budget_tokens` requirements, is at `https://platform.claude.com/docs/en/build-with-claude/extended-thinking.md`. Adaptive thinking is at `https://platform.claude.com/docs/en/build-with-claude/adaptive-thinking.md`, which shows the setup, the effort levels and Claude Opus 5.6 examples. Write down which page each setting comes from.

**Session 4: caching.** Prompt caching is used through `cache_control`. From `https://platform.claude.com/docs/en/build-with-claude/prompt-caching.md`, take the usage, the cache durations and the pricing benefits, then adapt one of its implementation examples to the tool-using request from session 1.